Kenji, a data engineer, finds that his local database helper no longer starts in the terminal. He tries VS Code, then a `claude -p` script, then a small Agent SDK app, and it's missing in all of them. The cause is one switch: his administrator turned off **Allow local MCP servers** on the **Connectors** page under **Organization settings > Desktop 3P** in the Enterprise Admin Console. With it off, Claude Code 2.1.335 or later doesn't start local (stdio) MCP servers that developers, projects, and plugins add. In sessions that use the developer's sign-in to the organization, Claude Code also follows the switch in VS Code, in `claude -p` scripts, and in Agent SDK apps. Kenji can ask the administrator to add the server's exact command to `allowedMcpServers` in the JSON on the **Claude Code** page.